The Apollo plugin for Claude Code and Cowork lets users prospect, enrich leads and load outreach sequences with Apollo.io. It is listed under `partner-built/apollo` in the anthropics/knowledge-work-plugins repository on GitHub and is powered by the Apollo MCP Server. Its README credits Apollo.io with the MCP server and Anthropic with the plugin specification. The plugin is released under the MIT license.